"Stability over velocity" is the Model Context Protocol (MCP) design principle that treats every addition as a permanent commitment and as a cost for client implementers to support. Adding to a protocol as widely adopted as MCP is easy, but removing from it is nearly impossible. MCP therefore moves deliberately and optimizes for decades, not quarters: a "no" today leaves the door open, while a "yes" closes it forever.